**Q: My understanding is that the "smart apps" in DXC Assure are narrow agents that each do one job. Have I got that right?**

Yes. In Assure, DXC Technology's Claude-powered orchestration platform for insurance, smart apps are purpose-built agents for single jobs. Anthropic's case study on DXC gives two examples of such jobs. One is first notice of loss, when an accident is reported. The other is reserving, which means setting money aside for a claim. The stated reason for building them this way is that clients can start small, prove value and then scale. Smart apps are one of Assure's four layers, alongside document intelligence, workflow orchestration and compliance.